Code that could be tidier, perhaps duplicating an existing helper, doing needless work, or sitting at the wrong abstraction level, is what one Claude Code skill targets. Four review agents work at the same time on helper reuse, simplification, efficiency, and abstraction level, and the fixes get applied. The skill is `/simplify`, which covers your changed code unless you give it a path or PR reference. It won't hunt for bugs, so run `/code-review` when correctness is the concern.